**A multi-step tool chain works either way; block placement is what varies**

A trip planner might need Claude to look up flights, then hotels, then local transit in sequence. In the Claude API, such a chain of calls doesn't depend on any particular placement of reasoning. What can vary is the position of the thinking blocks, for client tools and server tools alike, and one response using server tools can hold thinking blocks between its calls. The feature that changes this placement is interleaved thinking.